The owner of a small landscaping firm has quotes, suppliers, and crew schedules competing for his day. A plan to add a garden design service has sat untouched for a year. He asks whether any AI product is aimed at someone in his position.

Anthropic says it built Claude Duet, an app where Claude works as a proactive agent, for professionals and small business owners "with more on their plates than they can track." Its reasoning is that professionals of all kinds juggle many decisions a day, and it expects them to find the app most useful. According to Anthropic, Claude Duet helps users prioritize where to spend their time and energy, and helps them leave room for ambitious projects that felt impossible or daunting before. In practice, it brings forward what needs attention and completes tasks the user hands over.